A support technician at an insurance brokerage has a vague ticket: "The sign-in box went away and then something else happened." He cannot tell whether the employee closed the window or whether the app switched sign-in methods by itself, and asking again has not helped.

The log file of the local Microsoft 365 connector in Claude Desktop on 3P can settle it. With `microsoftAuthBroker` at `auto`, the connector falls back to the system browser when sign-in through the OS identity broker fails with an error that the broker cannot recover from. The log records that fallback as a `local_auth_broker_fallback` event.

A user canceling the broker dialog does not trigger the fallback, so the event does not come from someone simply dismissing the window. If he finds it, he fixes the broker requirement that caused the fallback and restarts Claude Desktop.